**Q: Our cost history is old and steel prices keep moving. My understanding is Claude for Manufacturing can still use those old jobs as long as it dates them. True?**

True. The quote-build skill tells Claude to cite each stale cost figure as of the date that its work order closed. A comparable priced in a different material market is still useful, but only if its age is visible. A volatile material price is cited as of its date, and the quote gets a validity caveat.

The skill asks for the same openness elsewhere. Currency or unit mismatches between the RFQ and the plant's cost data are surfaced, not converted silently, and Claude is never to quietly quote a date that the shop cannot hit.